To let only certain people use Claude in Slack, a Claude Enterprise organization gives a custom role the capability named "Claude Tag in Slack" and pairs it with the matching Member Access mode. That mode is labeled "Only members whose role allows it" and is selected under **Organization settings > Claude Tag**. Together they restrict the Claude Tag beta by role, whether a person tags Claude in a channel or writes to it privately.